To log or forward what Claude extracted as a JSON string, Java code first reads the parsed object and then runs it through `new ObjectMapper().writeValueAsString(...)`. With structured outputs in the Claude Java SDK, where a class defines the reply's JSON schema, the object sits in the first text block of the response.

```java
// params was built with .outputConfig(Shipment.class)
StructuredMessage<Shipment> response = client.messages().create(params);
Shipment shipment = response.content().stream()
    .flatMap(block -> block.text().stream())
    .findFirst().orElseThrow().text();
String json = new ObjectMapper().writeValueAsString(shipment);
```

The last `.text()` yields a `Shipment`, your own class, because the response type is `StructuredMessage<T>`.